**CMEK coverage on Claude Enterprise begins at the moment of adding**

CMEK, the customer-managed encryption key feature, protects data that a Claude Enterprise organization writes after its Azure Key Vault key has been added. The message **Encryption key configured.** confirms the addition, which is permanent. One duty remains for the Owner or Primary Owner who did the setup: informing the organization's users about the features that changed, since adding the key turns off or alters some features for all of them.